**How to fix two listener compile errors in a Zoom Windows Meeting SDK app**

A listener is a C++ class that implements an SDK event interface such as `IAuthServiceEvent`. These steps follow the Virtual Method Implementation Guide in the partner-built Zoom plugin (anthropics/knowledge-work-plugins), which is based on SDK v6.7.2.26830.

**If the compiler reports "No suitable user-defined conversion"**

1. Treat the message as a signature mismatch. A method in your listener differs from the interface, perhaps through a wrong parameter type or a missing `const`.
2. Print the real declaration from the SDK header. For the authentication callback, the command is:

```bash
grep -A 5 "onAuthenticationReturn" SDK/x64/h/auth_service_interface.h
```

3. Copy the signature exactly. Check the `const` qualifiers, pointer versus reference (`*` versus `&`), the parameter order and the return type.

**If a WIN32-only method won't compile**

The cause given by the guide is a forgotten `#if defined(WIN32)` wrapper. Put the wrapper around the method in the .h file and again in the .cpp file:

```cpp
#if defined(WIN32)
void onNotificationServiceStatus(SDKNotificationServiceStatus status, SDKNotificationServiceError error) override;
#endif
```

**Confirm that nothing is missing**

Pure virtual methods, the ones a listener has to implement, end in `= 0`. Running `grep "= 0" SDK/x64/h/*.h` lists all of them across the SDK. To count them per interface and compare with your own class, run:

```bash
grep -c "= 0" SDK/x64/h/auth_service_interface.h      # Should be 6
grep -c "= 0" SDK/x64/h/meeting_service_interface.h   # Should be 9
grep "override" src/AuthServiceEventListener.h        # Should match SDK count
```

The expected figures of 6 and 9 apply to v6.7.2.26830.